Leila is tired of approving prompts and wants to switch them all off before a long upgrade run on her company's warehouse software. Her settings already forbid edits to the old code.

The README of the Code Modernization plugin for Claude Code explains why that isn't enough. The deny rule `Edit(/legacy/**)` covers Claude's file tools and the shell commands it recognizes, but not a script that opens files itself. It advises keeping Bash on a prompted permission mode for the two steps that fan out many writing agents at once: `uplift` step 5b and `reimagine` phase E.

She can still reduce interruptions. Shell commands such as `python3` scripts, `scc`, `rsync`, her build and test commands, and anything outside the workspace keep asking even in accept-edits mode, and she can add allow rules for the ones she trusts.